# Troubleshooting Memory Stores on Self-Hosted Managed Agents Sandboxes

Memory stores (public beta) are persistent collections of text files that a Claude Managed Agents session reads and writes as a directory. These entries cover symptoms on a `self_hosted` environment.

**The store directory is missing from `/mnt/memory/`.** Check which worker is running. The `ant` CLI worker does not mount memory stores. Downloading and syncing are done by `EnvironmentWorker`, the SDK worker available in Python, TypeScript and Go. Check the platform next: self-hosted environments on Claude Platform on AWS and on Claude Models on Google Cloud (Anthropic managed) do not offer memory stores.

**Another session cannot see a note that the agent just wrote.** Self-hosted sandboxes hold a synced local copy instead of a live mount. The worker downloads each attached store to `/mnt/memory/<store-name>/` and reconciles it with the store on an interval. Other sessions see a write only once a sync has happened.

**A local edit lost out to other content.** When the local copy and the store conflict, the store's side wins.

**A file changed in a store attached with `access: "read_only"`.** On self-hosted sandboxes, the worker's `write` and `edit` tools and the upload path enforce read-only access. The filesystem does not, so a `bash` command can still alter the local copy. Cloud sandboxes behave differently, because there the mount itself is read-only at the filesystem level.

**A `file` or `github_repository` resource is not accepted.** Self-hosted environments take exactly one resource type, `memory_store`. It is listed in the session's `resources[]` array just as it is for a cloud session.